A developer tracing a feature that has already left the Model Context Protocol specification can find it on the same page that tracks features awaiting removal. The feature's row, first added when it was deprecated, is relocated on removal into that page's Removed section, where it links to the matching changelog entry. This gives one page a double role, current list and history. The page is the deprecated registry, `deprecated.mdx`, and SEP-2596 (Final, created 2026-04-17) sets out how its rows are added and moved.